An application built on the Claude Messages API may want to handle the model's text, its tool use and its extended thinking as each is produced, before the whole response is finished. All three can reach the application as incremental pieces called deltas: text deltas, tool use deltas and extended thinking deltas. The feature that sends them is streaming, which runs over server-sent events.